When a user wants Claude to act on a page that is already open in Chrome, with accounts that are already signed in, the fitting option is the extension and not the desktop app's side panel. It has a setup step that the built-in browser lacks, because the extension must be deployed or installed. That extension is Claude in Chrome, one of the two browsers that Team and Enterprise organizations control.